The compose-outreach skill in the Common Room plugin caps a LinkedIn message at 300 characters. According to the skill's formats guide, the platform limit is 400 characters, and the lower figure is deliberate: "we target 300 to prevent overruns". The cap is the first of the constraints that the guide lists for LinkedIn outreach. The Common Room plugin is one of the partner-built plugins in Anthropic's knowledge-work-plugins GitHub repository.